Session-start identity binding is how Claude Commerce Agents (Anthropic's anthropics/commerce-agents repository) establishes who is calling. The host, meaning the business's application that runs the agent, authenticates the caller and opens a session with the principal it resolved. For the shopping agent that principal is a customer id; for the merchant agent it is a merchant id together with an operator. Each backend method is handed the session object and takes the identity from there. A user id is never carried by a route or by a tool argument.